# Answering customer questions about Linked billing

Customers ask predictable questions before they link their Claude organization to an OAuth app. These answers are for the app owner's support team and cover Linked billing, the beta Claude Platform OAuth feature in which the customer pays for Claude API usage in the owner's product.

**"We pay for these requests. Do they run in our organization?"**
No. They run in the app owner's organization. Rate limits, usage tier, model access, and service tier all come from the owner, as do data retention and encryption keys.

**"Do our agreements and security settings with Anthropic carry over?"**
Four of them explicitly don't: zero data retention (ZDR), a business associate agreement (BAA), customer-managed encryption keys (CMEK), and the IP allowlist. None applies to a request that an app bills to the customer.

**"When is Linked billing the wrong choice for us?"**
An app owner shouldn't offer it to any customer whose usage needs coverage under HIPAA, FERPA, or customer-managed encryption keys.

**"Which of our controls still work?"**
The monthly spend cap that the customer sets for the app applies, and so does their organization's monthly spend limit.

**"Who do we contact about a charge from the app?"**
The app owner. Support for everything about the app rests with the owner, and that includes the Claude usage billed to the customer. Anthropic's part for these customers consists of the approval page and the Linked platforms page in the Claude Console. Owners should tell customers how to reach them.